A Function member may wonder whether discussing lab results with Claude adds to Anthropic's training data. It does not when the chat uses the Function integration, because Anthropic excludes those chats from model training. The integration in question is the Function Health connector, which links Claude to a member's results from the Function lab testing service.